A software engineering lead must publish a summary of what her team shipped, and the work is tracked as tickets in Linear. Anthropic used this very task to illustrate connectors, the links between Claude and outside tools, when it launched its Claude connectors directory on July 14, 2025. In Anthropic's example, asking Claude to "write release notes for our latest features" yields a helpful template. With Linear connected, she could instead ask Claude to "write release notes for our latest sprint from Linear". Claude then pulls the actual Linear tickets and generates professional release notes that are, in Anthropic's words, "ready to publish." The difference comes from the connection, which gives Claude the real tickets to write from.